**Approve in Microsoft Entra: when the Microsoft 365 permission check can't run**

**Approve in Microsoft Entra** is the option to select when the permission check for Claude's Microsoft 365 connector (Team and Enterprise plans) can't run because the tenant, the organization in Microsoft Entra, hasn't approved the connector. The alternative is to select **Copy link** and send the link to the Microsoft administrator. That single link covers both of the connector's apps, **M365 MCP Client for Claude** and **M365 MCP Server for Claude**.